# Worked example: from empty script to a session trace

This script uses the Anthropic TypeScript SDK (`npm install @anthropic-ai/sdk`) to provision Claude Managed Agents resources and start one session. All three calls belong to `client.beta`.

```typescript
import Anthropic from "@anthropic-ai/sdk";

const client = new Anthropic();

const environment = await client.beta.environments.create({
  name: "my-dev-env",
  config: {
    type: "cloud",
    networking: { type: "limited", allow_package_managers: true, allow_mcp_servers: true },
  },
});

const agent = await client.beta.agents.create({
  name: "Coding Assistant",
  model: "claude-opus-5-6",
  tools: [
    {
      type: "agent_toolset_20260401",
      default_config: { enabled: true, permission_policy: { type: "auto" } },
      configs: [
        { name: "web_fetch", enabled: false },
        { name: "web_search", enabled: false },
      ],
    },
  ],
});

const session = await client.beta.sessions.create({
  agent: { type: "agent", id: agent.id, version: agent.version },
  environment_id: environment.id,
  async_tools: { type: "enabled" },
});

console.log(session.id, session.status);
console.log(`Trace: https://platform.claude.com/workspaces/default/agents/sessions/${session.id}`);
```

The first call produces a cloud environment with limited networking that permits package managers and MCP servers. Its `id` looks like `env_...`.

The second defines an agent named "Coding Assistant" on `claude-opus-5-6`, with the agent toolset enabled under the `auto` permission policy and both web tools disabled.

The third joins the two. It identifies the agent by ID and version, passes the environment's ID as `environment_id`, and sets `async_tools` to `{ type: "enabled" }`. The result exposes `id` and `status`.

The last line prints a link for viewing the session's trace. It works as written for an API key in the Default workspace; for a key in any other workspace, replace `default` with the workspace ID.

For production use, run the agent creation once during setup and keep `agent.id`, since the agent persists and can serve every later session.